The `anthropic-beta` HTTP header and the `--beta` flag of the `ant` CLI both carry `managed-agents-2026-04-01` when a client outside the SDK lists the files of a Claude Managed Agents (beta) session by `scope_id`. That filter requires the value, and it has to be given explicitly. A raw HTTP request includes this header line:

```
anthropic-beta: managed-agents-2026-04-01
```

The CLI takes the flag on its listing command, with the session's ID in place of the placeholder:

```bash
ant beta:files list --scope-id <session-id> --beta managed-agents-2026-04-01
```